**What does the `advisor` key in a Managed Agents `multiagent` block do, and is it on out of the box?**

It is disabled by default. Once enabled, it gives the session's primary thread an advisor: a model the agent can consult mid-turn for strategic guidance. Typical uses are planning an approach, getting past an obstacle, or reviewing work before finishing. The enabled form has exactly two fields, `type` and `model`:

```json
{
  "multiagent": {
    "type": "multiagent_20261001",
    "advisor": { "type": "enabled", "model": "claude-opus-5-6" }
  }
}
```

Claude Managed Agents is in beta under the `managed-agents-2026-04-01` header. On Amazon Bedrock, advisor models and the `multiagent_20261001` type are not available.